**Q: Our Claude Team plan comes with monthly API credits and we barely touched them this cycle. Can we get the unused amount refunded, or bank it for later?**

Neither option is available. The monthly API credits included with Claude Max, Ultra, and Team plans come with the plan and aren't purchased, so they can't be refunded. They also expire at the end of each billing cycle, which means an unused amount can't be saved for a later cycle. To get value from this cycle's credits, spend them before it ends. Don't confuse these included monthly API credits with usage credits, which are something you buy.